Release 3.0.0 is the dividing line when an outdated Claude Enterprise MCP tunnel stack needs upgrading. A research preview tunnel on anything earlier takes the dedicated procedure for upgrading from research preview. Every other install simply moves to the latest release. The tunnel client signals that the time has come by logging a message with the words `is below minimum supported version`.